**We work in a private channel. I heard that Claude can't touch other channels from here, so it can't even read #incidents for us?**

That limit covers posting, replying, and reacting, not reading. Claude Tag can read another public Slack channel that it is a member of whether you ask from a public channel, a private channel, a group DM, or a one-to-one DM with Claude. The exception is guests: if the channel or group DM where you ask includes guests, Claude can't read the other channel from there. So from a private channel with no guests, Claude can read `#incidents`, provided that it's public and Claude belongs to it.